A consultant who sets up AI assistants for small clinics has two tools in front of her. One links the assistant to outside software, and the other gives it written instructions for a task. She can't tell whether they compete or belong together, or which to reach for first.

Anthropic addressed both points in an 11-minute article, "Extending Claude's capabilities with skills and MCP servers," dated December 19, 2025. Anthropic said that since launching Skills, two of the biggest questions it had heard from customers were: "How do skills and MCP work together? When should I use one versus the other?" MCP, the Model Context Protocol, connects Claude to third-party tools, and skills teach Claude how to use them well. The article breaks down that relationship, explains how to combine the two, and walks through examples in financial analysis and meeting preparation.